**I updated Claude Code, opened a fresh session, and my old scheduled tasks aren't running. Did I lose them?**

You are likely seeing a change made in Claude Code 2.1.329. In new signed-in sessions, most scheduled tasks saved by earlier versions have to be scheduled again. They still run if you reopen the session they belong to with `--resume`.

A related change affects how you leave a session. Choosing 'Exit and stop tasks' now ends that session's scheduled tasks, so they do not run again when you resume. The exception is exiting while Claude is responding, in which case the tasks are not ended this way.